**`webEndpoint`, `assetPath` and `setZoomJSLib` for Zoom for Government**

`webEndpoint`, `assetPath` and `ZoomMtg.setZoomJSLib` are the settings that point the Zoom Meeting SDK for Web at Zoom for Government (ZFG) endpoints, as shown in the partner-built Zoom plugin's zoom-meeting-sdk-web skill. Client View, the full-page integration, calls `setZoomJSLib` and passes `webEndpoint` to `ZoomMtg.init`. Component View, the embeddable one, passes both `webEndpoint` and `assetPath` to `client.init`.

```javascript
// Client View
ZoomMtg.setZoomJSLib('https://source.zoomgov.com/{VERSION}/lib', '/av');
ZoomMtg.init({
  webEndpoint: 'www.zoomgov.com',
  ...
});

// Component View
await client.init({
  webEndpoint: 'www.zoomgov.com',
  assetPath: 'https://source.zoomgov.com/{VERSION}/lib/av',
  ...
});
```